**I'm writing our onboarding runbook for offering Claude EFS. Which setup steps go in it, and do they change by platform?**

The standard organization setup for offering Enterprise Frontier Safeguards (EFS) to customers has three steps:

1. Accept the terms.
2. Connect your bucket, where safety data goes.
3. Create your workspaces.

List these as a one-time task, since you do them once.

Two platforms branch off. On Amazon Bedrock, follow the guide "Offer Enterprise Frontier Safeguards on Amazon Bedrock", which covers both applying and setting up. On Claude Models on Google Cloud (Google managed), the Google Cloud setup steps for platforms replace the standard steps. The feature is in beta and needs Anthropic's approval first.